**`TeamClock`: one object per task**

`TeamClock` is the Python stopwatch class in the Claude Cookbook recipe "Multi-agent teams under latency pressure and budgets". Each task gets exactly one instance, and the lead agent and all helper agents hold a reference to it. The optional budget lives on the same object, so both elapsed time and budget belong to the team. A helper spawned about three minutes into the task sees `[elapsed 182s]` on its very first turn, not 0s. Under a 600-second budget it sees `[elapsed 182s / 600s]` and does not receive a fresh 600 seconds.